**Q: I recall the `search-discovery` skill suggesting a mix for gift shortlists, something like a safe one, a fun one and a cheaper one. Do I have that right?**

Yes. In Anthropic's `anthropics/commerce-agents` repository, the `search-discovery` skill gives the shopping agent this instruction for items bought for someone else: "Where a spread helps, include one dependable pick, one meant to delight, and one that costs less."

Note the condition at the start. The three-way mix applies where a spread helps, so it is not required for every gift request. It also sits inside the skill's general shortlist rule, under which the agent shows three to six options in `present_products` with the one it recommends placed first.